**`organization.invites.retrieve` and `organization.invites.delete` (Anthropic TypeScript SDK, beta)**

`client.beta.organization.invites.retrieve` sends GET /v1/organizations/invites/{invite_id} and returns a `BetaOrganizationInvite`. `client.beta.organization.invites.delete` sends DELETE to that path and returns an `InviteDeleteResponse`. Each of these beta methods takes `inviteID` as its only argument, with no parameters object after it. The invites resource offers no `update` method in the Anthropic TypeScript SDK.

```ts
client.beta.organization.invites.retrieve(inviteID); // -> BetaOrganizationInvite
client.beta.organization.invites.delete(inviteID);   // -> InviteDeleteResponse
```